Evaluator-optimizer workflows pair a generating AI system with an evaluating one in repeated feedback cycles, and Anthropic's "Building Effective AI Agents" guide lists conditions for avoiding them. These include first-attempt quality that already meets requirements, evaluation criteria that are subjective or unclear, and time and cost constraints that outweigh the quality improvements. The guide also says to avoid the pattern when deterministic solutions exist, when the evaluator lacks the domain expertise for meaningful feedback, or when performance degradation outweighs the benefits.